**Q: I assumed the Flexpa connector for Claude only pulls data from insurance companies. Have I got that right?**

No, its reach is wider than insurers. Flexpa's listing in the Claude marketplace names three kinds of origin for your records: major payers, provider organizations, and health information networks. Payers are the insurance side, so your assumption covers only one of the three.

Flexpa also normalizes the records that it retrieves, so the same questions work across sources. Whether a piece of your history came from a payer, a provider organization or a health information network, you can ask about it in the same way. The connector retrieves the data after you authorize access, and it returns everything as one normalized FHIR record.